**Q: ClinicalTrials.gov results deadline in Anthropic's clinical-trial-protocol skill: one year from when the paper is published?**

No, the clock runs from the primary completion date, not from publication. The clinical-trial-protocol skill in the anthropics/healthcare repository says results are posted to ClinicalTrials.gov per 42 CFR Part 11, if applicable, within 1 year of the primary completion date.

The posted results include participant flow, baseline characteristics, primary and secondary outcome measures, and adverse events. The primary manuscript has a separate target in the same policy, which is within 12 months of study completion. Both appear in Section 10.11, Publication and Data Sharing Policy. The skill's protocols are preliminary and are not regulatory advice.